No role hides comments from a member who can open the Security posture page in claude.ai. A person added today sees what an Owner sees: colleagues' comments, comments that predate the person's access, and comments on accepted risks for automatic or information-only controls, which the page labels "reasons". Even the view-only level exposes all of this, so granting a custom role **Can view** or **Can manage** also grants the full set of displayed comments.